A freelance web developer named Amara has a theory: if she hands the heavy reading in Claude Code to helper agents, that work won't eat into her usage allowance.

The theory is wrong about usage. A Claude Code subagent, the specialized assistant that Claude delegates a task to, sends its own requests, and those requests count toward the same usage limits as the main conversation.

What a subagent does have separately is its own context window, along with a custom system prompt and specific tool access. It runs under Amara's permission rules. The benefit she gets from delegating is in context: search results and file contents stay in the subagent's window, and only the summary returns to her main conversation. She should delegate to keep that conversation uncluttered, and count the subagent's requests as part of her own usage.